**Seven cells or twelve? Budgeting a Claude model and effort search**

With three Claude model tiers and four effort notches, as an illustration, testing everything takes twelve eval cells. Tracing only the edge between acceptable and unacceptable quality, beginning top-left and never doubling back, takes roughly seven, and it skips the priciest corner. The money saved may be minor on an inexpensive eval: about $20 all-in covered the entire grid in one measured program, and in such cases the gain is a plan that can be registered in advance. This boundary-tracing method is the staircase walk.